**State, secrets, hosting and tests for an autonomous coding agent**

State coordination goes through AWS SSM Parameter Store, secrets sit in AWS Secrets Manager, and container images are kept in Amazon ECR. Infrastructure is handled with AWS CDK in TypeScript plus CloudFormation, while CloudWatch Logs and ADOT (AWS Distro for OpenTelemetry) cover observability. Five GitHub Actions workflows provide CI/CD, S3 with CloudFront hosts the frontend, and end-to-end testing of the harness uses Playwright. This is the stack behind the agent-running harness of anthropics/riv2025-long-horizon-coding-agent-demo.